Gabriela's Claude Code extension offers a log search that other extensions call. Big searches return nothing until they finish, and when several subagents search at once she can't tell whose request is whose.

In Claude Code, her extension is a mod, and the search is a method on a noun, something a mod provides for other mods to call. Version 2.1.333 (November 30, 2026) added streaming methods to nouns. A streaming method is written as `async function*`, and a second parameter with no default is handed `{ signal }`:

```js
async function* search(query, { signal }) {
  // yield matches as they are found
}
```

The release also added `agentId` and `tool_use_id` to `next.origin` on a mod noun's events. Gabriela's hook reads those to tell which subagent or tool call asked.